Lena maintains tooling for a university research group. Her script cancels outstanding invitations to the group's Anthropic organization, and to tell failures apart she has been searching the raw reply text for keywords. The workaround is brittle, and she would prefer one exact place to look.

The script uses Delete Invite, the Claude API's beta organization endpoint that deletes a pending invite through `DELETE /v1/organizations/invites/{invite_id}`. For errors listed for this endpoint, the code sits at a fixed location in the response body: `error.details.error_code`. To reach it, Lena parses the body, opens the `error` object, opens `details` inside it, and reads `error_code`.

The code listed for Delete Invite is `sandbox_egress_restricted`, returned with HTTP status 403. Lena compares `error.details.error_code` against that string. She keeps a fallback branch as well, since the endpoint can also return the general HTTP errors that any method can.